**Feedback channels for MCP Apps**

MCP Apps, the interactive UI that MCP servers render inside Claude conversations, has two channels for feedback. The email address is mcp-apps@anthropic.com. The other channel is the issue tracker of the modelcontextprotocol/ext-apps repository on GitHub, where you can open an issue. Use either one to report a problem with MCP Apps or to suggest a change.